`stop_reason == "refusal"`, which marks a request that Claude declined, counts as a wrong classification in the Python ticket routing evaluation function. The function raises no error. It returns an empty summary, an empty intent, `False` for correctness and the call's token usage, so one refusal doesn't stop the evaluation.

```python
if message.stop_reason == "refusal":
    return "", "", False, usage
```